**Role-based connector permissions in Claude Enterprise: what blocking looks like**

Role-based connector permissions control which connectors and connector tools a Claude Enterprise member can use through their custom roles. A blocked connector doesn't appear in the connector menu, whereas a connector with at least one granted tool does. In connector settings, each blocked tool is grayed out with "This tool is not enabled for your role. Contact your administrator." Asked in a conversation to use a blocked tool, Claude reports that it has no tool for the task.